Cloud SQL for PostgreSQL is the store in the Google Cloud example of Claude apps gateway. The instance is created on a VPC via Private Services Access, which is set up once per VPC, so it has no public IP. The Cloud Run or GKE runtime must be on that VPC or routed into it.

```bash
gcloud sql instances create claude-gateway-db \
  --database-version=POSTGRES_16 --edition=enterprise --tier=db-g1-small --region="$REGION" \
  --network="projects/${PROJECT_ID}/global/networks/${VPC}" --no-assign-ip
```

The gateway connects with `postgres://gateway:<password>@<private-ip>:5432/claude_gateway?sslmode=require`.